**If I ask the Claude API which RBAC Groups have Claude Code managed settings, my understanding is that the top-priority group comes first in the list. Have I got that right?**

You have. The beta endpoint List RBAC Group Claude Code Managed Settings returns the RBAC Groups that have Claude Code managed settings, with the highest precedence first:

```
GET /v1/organizations/claude_code/managed_settings/rbac_groups
```

What it lists is the set of groups that have Claude Code managed settings. Adding an `rbac_group_id` to the end of that path addresses a single group, whose settings you can retrieve with `GET`, create or replace with `POST`, and delete with `DELETE`.